Halfway through a staging run, a data engineer notices that the agent needs to write to a directory it cannot touch, and expects the approval flow that widens network access to widen this as well.

It won't. NVIDIA OpenShell fixes filesystem, Landlock and process rules when a sandbox starts, and by its design only network rules change mid-session. The openshell-policy reference in anthropics/claude-quickstarts follows that: it never grows filesystem, Landlock or process rules, and takes them from `base.yaml` only. Its `grow` step, which decides an agent's proposals for more access during discovery, does not cover them.

The fix is to put the filesystem change into `base.yaml`, which the architecture document says also needs a new signature. OpenShell does not log filesystem denials, so the reference's denial records will not show the blocked write either.